A 7% increase in midterm scores in large intro CS courses and a fivefold increase in student questions during discussion sections were the student-side results. On the instructor side, grading took half the time, and feedback arrived 60x faster because work was graded in minutes rather than days. These figures were reported in Anthropic's customer case study on Pensive, an education company that builds AI teaching assistants for universities with Claude.